Logic needed across the TypeScript port of toml 0.10.2 was given single homes. Emulating Python's `%r` falls to `_repr` in `tz.ts`, which fan-out files must import rather than re-derive. Dispatch by type uses a `Map` keyed by constructor refs and the tags `'str'`, `'bool'`, `'int'`, `'float'` and `'list'` from `_py_type`, also in `tz.ts`. A value is a table when `Object.getPrototypeOf(v)` is `Object.prototype` or `null`, tested by `isTable()` from `decoder.ts`. The number path replaces `Decimal`, while numpy/pathlib encoder subclasses survive as no-op shims under their original names. All of this is amendment A2 in `examples/run1-toml/RULEBOOK.md`, anthropics/code-migration-kit-with-claude-code.